Omar launched his first web app over the weekend. Friends who tried to register told him that the verification message never reached them, and he cannot tell where the fault lies.

The Proxy Mail QA plugin, available in the Claude marketplace, includes a skill named `email-delivery-troubleshooting`. It finds out why an app's emails aren't arriving and fixes the cause. The message types it handles are sign-up, verification, login-code, magic-link, password-reset and invite emails, so Omar's missing verification message is within its range. Its coverage includes email providers that are in sandbox or test mode, with Amazon SES named as one such provider. If Omar's provider is still in such a mode, that is a situation the skill covers.